Claude in Xcode, the Claude integration in Apple's Xcode 26 IDE, shows one message when a user runs out of usage: "You've reached your rate limit, please try again later." The text is the same whether the user has reached the limit with the five-hour reset period or the weekly usage limit. Both limits are shared with the user's chats with Claude.